# Troubleshooting: the Cowork option is missing from Claude's message box

**Symptom.** You open claude.ai or Claude Desktop to start a Cowork session, in which you describe an outcome and Claude works through the steps to reach it, but the message box shows no **Cowork** option. In the legacy setup, the box offers **Chat** and **Cowork** as separate choices.

**Known causes.** The two options are hidden in cases such as these four: Chat and Cowork are combined for your account, incognito is on, your organization has turned off Cowork, or Cowork in the cloud is off for you. The list is not exhaustive.

**If your account is combined.** An account where Chat and Cowork have been merged has nothing to select. Open any new conversation and describe the task straight away.

**If incognito is on.** An incognito chat can't run Cowork, so both options disappear while it is active. Switch incognito off and they return.

**If an organization setting is responsible.** When Cowork has been turned off for your organization, an admin is the person to ask. On Team and Enterprise plans, the web and mobile versions also depend on **Cowork in the cloud** being on for you.

**A similar symptom with a different cause.** Sometimes the **Cowork** option is visible, but selecting it brings up a request to upgrade. None of the four causes above explains that. The prompt means that your current plan doesn't include Cowork.